**Reviewing a teammate's PR: they claim this makes `subtitle` optional in Claude's structured output. Should I approve it?**

```java
static class Album {
    public String title;

    @JsonProperty(required = false)
    public String subtitle;
}
```

The claim is wrong, so ask for a change. The Claude Java SDK ignores the `false` value in `@JsonProperty(required = false)`. Any structured outputs schema that it derives from a class marks all properties as required, so `title` and `subtitle` are both required here.

If the property shouldn't be in the schema at all, put `@JsonIgnore` on the `public` field. If it belongs in the schema but sometimes has no real value, use `@JsonPropertyDescription` to say what goes there in that case, for example a death year described as "The year the person died, or 'present' if the person is living."